**The `streamHandlerExecutor` builder option and its sharing hazard**

`streamHandlerExecutor` configures, for an entire Anthropic Java SDK client, the executor on which async stream handlers run. Keep a bounded executor given here away from `completionExecutor`, the option for the executor that starts async requests and processes their responses. Every async stream occupies a `streamHandlerExecutor` thread until it ends, so in a shared pool a handful of Claude API streams could use all threads and delay every other async call.

```java
import java.util.concurrent.Executors;

AnthropicClient client = AnthropicOkHttpClient.builder()
    .fromEnv()
    .streamHandlerExecutor(Executors.newFixedThreadPool(4))
    .build();
```